The unified Claude experience, Anthropic's merger of Claude chat and Claude Cowork, is rolled out in a Claude Enterprise organization by its admins, who manage the process in Organization settings and control access by role. One group is treated differently: organizations that use zero data retention for Claude Code stay on their current configuration.